Root ownership and mode `0755` are what Claude Desktop's preinstalled remote server and Claude Code receive when an administrator sets them up on a Linux SSH host. Stage the downloaded `server` and `claude` files in a folder writable only by root, and work there as root. Hosts that enforce an application allowlist need both installed files added to that list. Three `install` commands create the folders and copy the programs into `/usr/libexec/claude-desktop-ssh`:

```bash
HELPER="<SSH helper version>"
CODE="<Claude Code version>"
P=/usr/libexec/claude-desktop-ssh
install -d -m 0755 -o root -g root "$P" "$P/srv" "$P/srv/${HELPER:?}" "$P/ccd-cli"
install -m 0755 -o root -g root server "$P/srv/${HELPER:?}/server"
install -m 0755 -o root -g root claude "$P/ccd-cli/${CODE:?}"
```